**Valid legal process under Anthropic's government request policy**

Valid legal process is what Anthropic requires before it discloses customer or end-user information to a government. Anthropic gives two examples of it: a validly issued subpoena and a validly issued warrant. These are illustrations rather than a complete list. The requirement gives way when Anthropic believes that an emergency may result in imminent physical harm or death and that providing the information without delay may avert it.